Custom pens at a promotional print shop sell in batches of 50, from 50 up to 5,000, with an imprint of 3 to 30 characters. The shop's PHP order tool has Claude read customer emails, and hand-written `if` statements check each result.

The Claude PHP SDK's `#[Constrained]` attribute for structured outputs (schema-shaped replies on Claude Platform) can state all five rules:

```php
class PenOrder implements StructuredOutputModel
{
    use StructuredOutputModelTrait;

    #[Constrained(minimum: 50, maximum: 5000, multipleOf: 50)]
    public int $quantity;

    #[Constrained(minLength: 3, maxLength: 30)]
    public string $imprint;
}
```

These five arguments, `minimum`, `maximum`, `multipleOf`, `minLength` and `maxLength`, are the SDK-validated constraints. The SDK treats each the same way. It strips the constraint from the schema sent to the API, appends it to the field's description so that Claude can read it, and validates the response against it. The API does not enforce any of the five; the check happens in the PHP process.